**Glossary: Message Batch names in the Claude Ruby SDK**

Message Batches let an application send a set of Claude API requests at once and fetch the replies afterwards. These are names that appear in Ruby code once a batch exists. `batch.id` is the ID returned when the batch was created.

**`auto_paging_each`.** The iterator used when listing batches. The full call is `client.messages.batches.list.auto_paging_each`.

**`cancel`.** The method that stops a batch: `client.messages.batches.cancel(batch.id)`.

**`content`.** The blocks of a succeeded reply, found at `result.message.content`. Each block has a `type`. Plain text is produced by discarding everything except `:text` blocks and joining what remains:

```ruby
text = result.message.content.filter_map { |block| block.text if block.type == :text }.join
```

**`error`.** The details of an `:errored` result. The kind of error sits two `error` levels down, at `result.error.error.type`. The repetition is intended.

**`result`.** The outcome attached to each entry, read as `entry.result`.

**`results`.** Not a method in Ruby. Code that calls `batches.results` has to be changed to `results_streaming`.

**`results_streaming`.** The method that delivers batch output. It takes the batch ID, and you walk through the entries with `.each`:

```ruby
client.messages.batches.results_streaming(batch.id).each do |entry|
  puts "[#{entry.custom_id}] #{entry.result.type}"
end
```

**`type`.** The Symbol on a result that says how its request turned out, usually examined with `case result.type`. A `when :succeeded` branch works with `result.message`, a `when :errored` branch reports the error type, and `else` handles the remaining two values, `:canceled` and `:expired`.